Titan MCP, the integration that the Titan Email plugin uses to connect Claude to a Titan business email account, exposes its functions as individual tools, and each one has its own permission setting. In Claude's connector settings, a user can set any tool to one of three options: Always allow, Needs approval, or Blocked. For example, `searchMsgs` could be set to Always allow while `insertEvent` is set to Needs approval.